`{ deny: reason }` is the return value with which a Claude Code mod's `settings.read` hook refuses a request for settings. When a hook refuses Claude Code's request this way, the debug log repeats the hook's reason inside parentheses:

```text
settings.read: refused to the engine (engine: $.settings.read: <reason>); the settings' own values stand
```

Take the text that appears in place of `<reason>` and search your mod's code for it. A match means your own hook did the refusing.